**`Could not refresh your login because another Claude Code process is refreshing it`**

This Claude Code message is not a rejection of your login. Your saved claude.ai login had expired and needed renewal, but the shared refresh lock was held by another Claude Code process on the same machine, or was left behind by a process that exited. While this session waited, the refresh made no progress, so Claude Code stops the request before sending it.

```text
Could not refresh your login because another Claude Code process is refreshing it (or exited mid-refresh) · Try again in a minute; if it keeps happening, close other Claude Code windows or sign in again with /login
```